"Which of these jobs are moving and which are sitting still?" asks the product lead of a bird-survey app. Its Claude Managed Agents (beta) agent sorts field reports through dynamic workflow runs, and the admin page is rebuilt from the session's event list whenever it loads.

Listing events with `types[]` set to `workflow_run.created` and `workflow_run.status_ended` reveals only which runs are open. Adding `workflow_run.status_running` and `workflow_run.status_idle` to that filter answers the lead's question: for each open run, the newest status event says running or idle. A run may not have a status event yet, so the page needs a state for that case.

The "running" label has limits. `workflow_run.status_running` doesn't mean a thread is at work, and a run paused after an interrupt might still show as running.